**Is there a single Admin API key that spans every organization we own? And will our older keys break?**

A single key is possible under Centralized Management, which went out of beta on December 8, 2026. Two conditions apply: your parent organization must be enrolled, and it must include a Claude Enterprise organization. Once both hold, you can create Admin API keys at admin.claude.com that work across all of the parent's organizations.

Where you create a key matters. New Admin API keys made in claude.ai or in the Claude Console cover one organization only.

Your older keys are safe: the release note said that existing keys keep their access.